`investigation-summary` is a skill in the Employment Counsel plugin (`employment-legal`), which is part of Anthropic's claude-for-legal GitHub repository. It takes a privileged investigation memo and drafts a stripped-down summary suited to one particular audience. Three versions are available: one for HR, one for leadership and one for outside counsel. The skill's description says to use it "when an investigation memo needs to be communicated to an audience that should not see the full privileged work product." As with every output of the plugin, the summary is a draft for attorney review.